**Self-test: project IDs for claude.ai project tags**

These exercises cover the project tag endpoints (beta) on Claude Platform. claude.ai has classic projects and projects in the new projects experience.

**1. A response contains a `chan_` ID in `claude_project_id`. What kind of project is it?**
It is a project in the new projects experience.

**2. Which response field gives the upgraded project's ID when you hold the classic ID?**
There is none. An upgrade archives the classic project and creates a separate project in the new projects experience with another ID, and no field links the two.

**3. A project was upgraded on November 30, 2026. Can you assume it has the classic project's tags?**
No. Tags normally carry over, but projects upgraded on or before that date might need their tags added again.

**4. A user continues a chat that began a week before the upgrade. Where does its usage count?**
Under the classic project and that project's tags. The same holds for sessions that started before the upgrade.

**5. A tag request returns `404`. Was the project deleted?**
Possibly, but the error alone doesn't settle it. A new-experience project that is protected with trusted devices, meaning people can use it only on a device they registered as trusted, produces the same `404`, because an Admin API key isn't tied to a device.

**6. Does one Claude Enterprise Analytics API call list both kinds of project?**
No. Use Get Chat Project Usage for classic projects and `GET /v1/organizations/analytics/projects` for the new projects experience. Each reports the ID as `project_id`, and each needs the Analytics API turned on and the `read:analytics` scope.